**Can someone show me a complete raw HTTP request for calling an MCP tool?**

Here is a Model Context Protocol (MCP) Streamable HTTP `tools/call` request, revision 2026-07-28, for a tool named `get_weather`:

```http
POST /mcp HTTP/1.1
Host: example.com
Content-Type: application/json
Accept: application/json, text/event-stream
MCP-Protocol-Version: 2026-07-28
Mcp-Method: tools/call
Mcp-Name: get_weather

{
  "jsonrpc": "2.0",
  "id": 1,
  "method": "tools/call",
  "params": {
    "name": "get_weather",
    "arguments": {
      "location": "Seattle, WA"
    },
    "_meta": {
      "io.modelcontextprotocol/protocolVersion": "2026-07-28",
      "io.modelcontextprotocol/clientInfo": {
        "name": "ExampleClient",
        "version": "1.0.0"
      },
      "io.modelcontextprotocol/clientCapabilities": {}
    }
  }
}
```

The body's `params` holds the tool's `name`, its `arguments` and a `_meta` object with the protocol version, client info (`name`, `version`) and client capabilities. `Mcp-Method` repeats `method`, `Mcp-Name` repeats `params.name`, and `MCP-Protocol-Version` must match the version in `_meta`.